Under Claude Tag read-only mode, claude.ai and Slack refuse five kinds of change made by a person, with some exceptions:

- Turning Claude on or off
- Changing other setting values, such as instructions and the model
- Attaching and detaching Claude Tag Bundles, which give Claude access to things such as repositories
- Setting up or removing a channel in claude.ai's administrative settings
- Disconnecting a Slack workspace in claude.ai

The refusals apply to organization owners as well. The mode supports pipelines built on the Claude Tag API, a beta for Claude Enterprise organizations only.